**Getting Sketch ready for Claude**

Before Claude can work with a design through Sketch's local server, the user has to start that server from inside the app. Two things come first: Sketch must be running, and a document must be open. Pressing the S key then brings up the command bar, where the user types "MCP". The entry to choose for launching the Sketch MCP server is "Start MCP Server".